# Worked example: one afternoon on Linux with Claude Code 2.1.326

Priya updated to Claude Code 2.1.326 (November 16, 2026), turned on the Bash sandbox, and started a session with a folder that didn't exist yet:

```bash
claude --add-dir ../build-output
```

**The folder was already there.** Her setup script failed when it tried to create `../build-output`. On Linux and WSL, this release made the Bash sandbox create some missing `--add-dir` folders before each sandboxed command. Commands that create those folders can fail, skip, or land inside them. She changed the script to tolerate an existing folder.

**A rewritten command stayed sandboxed.** Her permission hook swapped in a different command while approving. Because the original had been checked as sandboxed, the replacement remained in the sandbox. The same rule covered SDK hosts, and the approver can add `dangerouslyDisableSandbox: true`.

**A subagent declined a git command.** It was isolated in a worktree, and the command could rewrite a branch shared with her checkout. Such subagents began refusing some of these Bash git commands in any repository. Sessions weren't affected, so she ran the step from her session.

**Edits in the mods folder kept asking.** The release made edits in a session's mods folder ask more often and narrowed the folders that sandboxed commands can write to. Since every single edit asked, she searched the folder for a link to an unreadable or network path, found one to a network path, and removed it.

**A write to `.credentials.json` was refused.** Claude's file tools stopped writing to Claude Code's sign-in files, and the Bash permission check began asking before more commands reach them.